Trying adaptive thinking while holding a fixed budget in reserve is possible on the 4.6 models of the Claude API. Claude Sonnet 4.6 and Claude Opus 4.6 run adaptive requests, and they also keep serving the deprecated extended thinking mode, so an application can switch over and later fall back. The safety net is gone once the application calls Claude Opus 5.6 or another Claude 4.7 or later model. The fallback consists of `thinking.type` set to `"enabled"` together with `budget_tokens`.